`webinar_token:read:live_streaming` is a Zoom classic OAuth scope described as "View live streaming webinar token information", and `webinar_token:read:admin:live_streaming` carries the same description. Each has exactly one associated API, Get a webinar's join token for live streaming. These entries come from the classic scopes reference in the oauth skill of the partner-built Zoom plugin, which Anthropic's knowledge-work-plugins repository holds.